**Q: I just installed the corporate-legal plugin from Anthropic's claude-for-legal repo. How do I set it up, and will it make me answer questions about areas I don't work in?**

Run the setup interview with this command:

```
/corporate-legal:cold-start-interview
```

The cold-start-interview skill is modular, so it is built to avoid questions about work you don't do. It first identifies which of four practice areas apply to you: M&A, Board & Secretary, Public Company, and Entity Management. It then asks targeted questions for each active module and writes only the relevant sections to the plugin config. A corporate secretary who activates only Board & Secretary, for example, gets the questions and profile sections for that module rather than for all four.